Traffic to a real-estate listing writer comes in spurts: agents generate several descriptions, go to a showing, and return later. The developer uses prompt caching on the Claude API and wonders whether keeping cached content alive longer would catch more of those returning requests. He has request timestamps but no usage data.

He can size the option before changing anything. The method is a TTL walk, where TTL is how long a cache entry lives. He sorts the timestamps and counts a hit whenever the gap to the previous request is <= the TTL, since reads refresh the entry. He then repeats the walk once for each cache TTL his platform offers.

The difference between the results for the durations is the ceiling of the longer-TTL lever on his real traffic. It marks the most the longer duration could gain, which lets him rank it against other cost changes.